Bug, How-to and Feature request are three categories in the taxonomy of the ticket-triage skill, part of Anthropic's customer-support plugin. Bug means the product is behaving incorrectly or unexpectedly, signaled by words such as error, broken, crash or not working. How-to means the customer needs guidance on using the product, with phrases like "how do I", "where is" or configure. Feature request means the customer wants a capability that doesn't exist, often phrased as "would be great if", "wish I could" or "any plans to".